**TestDino audits**

The TestDino audit flow is a capability of the TestDino plugin that is applied to Playwright test code. It appears under Audits in the TestDino Plugins README's list of what users can do. With the plugin connected to an AI agent, a user can start it with a natural-language request such as this one from the README's usage examples:

```text
Run a TestDino audit on this Playwright spec
```